Before promising anything to her manager, a developer at a chain of veterinary hospitals wants to know what it takes to control Claude in the company's Slack from a Python job.

The Claude Tag API is the tool for this, and three conditions apply. The organization has to be on Claude Enterprise, because the API is available to Claude Enterprise organizations only. The API is in beta, under the beta header `experimental-claude-tag-2026-10-21`. Requests also need an Enterprise Admin API key. With the Python SDK, she puts that key in the `ANTHROPIC_API_KEY` environment variable and creates the client with no arguments. The calls sit under `client.beta`:

```python
client = anthropic.Anthropic()

page = client.beta.organization.claude_tag.slack_channels.list(
    slack_workspace_id="T01ABCD2EFG",
    slack_channel_id="C05HJKL6MNP",
)
```

This call looks up one channel by Slack's own workspace and channel IDs.